**We're about to share an existing channel with a partner company through Slack Connect. Our old Claude Tag bundles stop working there once it's shared, don't they?**

They keep working. Once Claude is turned on in a Slack Connect channel, it has the connector credentials from bundles attached directly to that channel, including bundles attached before the channel was shared. It also has the credentials from any bundle attached specifically for Slack Connect channels. Claude can use them for anyone it answers there, and that includes the other company's people. Before you share a channel that already has bundles, check its **Claude's access** table and remove the channel from any bundle you don't want used for the other company.